Lena, a startup CTO, is planning to move several important AI workflows to Claude and wants to know whether another company has done that with Anthropic's tooling for reworking prompts.

Anthropic's October 14, 2024 announcement of the prompt improver named one: Kapa.ai, a technology company that turns a technical knowledge base into a production-ready AI assistant. Kapa.ai used the prompt improver, a feature of the Anthropic Console in which Claude automatically refines existing prompts, to migrate multiple critical AI workflows to Claude. Finn Bauer, Co-Founder at Kapa.ai, said: "Anthropic's prompt improver streamlined our migration to Claude 3.5 Sonnet and enabled us to get to production faster." Anthropic also describes the improver as ideal for adapting prompts originally written for other AI models.